Reviewing a retention dashboard that Claude built from her team's Slack channel, a finance analyst named Wen spots a stale number. Her habit is to take a screenshot, circle the cell and describe its location in chat.

She can point at the problem on the page itself. After Claude Tag publishes a page from a Slack channel or a thread in a channel, Claude keeps watching that page for comments. Wen opens the page, starts a comment on the part that she wants changed, and either sends it with **Send to Claude** or mentions `@claude` in it:

```text
@claude the churn figure in the summary table is from July. Pull the August number and update the chart to match.
```

This route does not cover a page that Claude published in a direct message. Changes to such a page are requested in that conversation.